The Step 7 quality checklist in Task 5 of the initiating-coverage skill is the verification Claude runs before delivering an equity research initiation report. Its length requirements are 30-50 pages, 10,000-15,000 words, 25-35 embedded charts and 12-20 tables. The skill, part of Anthropic's anthropics/financial-services repository, makes the checklist a gate on delivery: "IF ANY ITEM FAILS, DO NOT DELIVER. Fix before proceeding."